If an organization's customer-managed encryption key is unusable, for instance after being disabled or revoked, Artifact downloads from the Compliance API endpoint `GET /v1/compliance/apps/code/artifacts/{artifact_id}/content` fail until the key works again. That failure is a `400` whose `error.details.error_code` is `cmek_key_disabled`. A separate case is an export that can't currently be served for an organization using such keys. The advice there is to try later and reach Anthropic support if it persists, and the response is a `422` with `cmek_org_unsupported`.